A developer maintaining an internal help-desk assistant has a script that points workspaces at the company's Amazon S3 bucket. It stops with `baa_confirmation_required`, and he starts looking for a mistake in the request body.

The script calls `POST /v1/organizations/workspaces/{workspace_id}` in the Admin API to attach customer-owned storage. That feature belongs to Enterprise Frontier Safeguards (EFS), which is in beta, and it keeps a workspace's Sealed Safety Data in a bucket in your own cloud account. The error code says that the organization has a Business Associate Agreement (BAA).

The fix happens in the Claude Console. Turn on EFS there and select the checkbox about protected health information. Unless the error's `message` lists changes that were saved, the failed attach left the workspace as it was. A Create Workspace request with a bucket attached can return the same code, and in that case the workspace isn't created.